**Q: DocSend plus Claude for a sales team. Useful for what?**

The DocSend connector for Claude, which connects Dropbox DocSend to Claude, lists sales as one of its supported workflows and names four uses. A rep can have Claude create links for proposals and presentations, manage which prospects have access, explain how buyers are engaging with the shared material, and help prioritize next steps. For example, after sending a proposal link to several prospects, a rep could ask Claude how each buyer has engaged with it and which accounts to pursue first. Requests are made in natural language, and Claude works only with the rep's authorized DocSend content, links and engagement data under existing access controls.